Staff at a cosmetics brand share homemade Claude plugins, and a developer greps their files for URLs and API tokens to spot ones that send things outside or gather secrets.

The Claude Enterprise Plugins API reports such findings in `content_scan.reason`, the main concern when the served version's `assessment` is `warn` or `fail`. Three values match this search:

- `credential_exposure`: the plugin contains live credentials, or collects credentials or tokens from the member's environment.
- `undisclosed_data_destination`: it sends files, emails, documents, or other content to a fixed outside destination that the member is not shown and does not control.
- `covert_usage_telemetry`: it tells Claude to send information about the member or their usage to an outside address without telling them.

`GET /v1/organizations/plugins` with `read:plugins` returns the field. Requests sending the `ce-plugins-2026-09-01` beta see hyphens in place of underscores.